**Timeline: from model to released quote in rfq-to-quote**

This timeline follows steps 7 to 11 of `rfq-to-quote`, the skill in Anthropic's Claude for Manufacturing plugin that carries a request for quote through to a drafted quote.

**Step 7, design.** After reading `reference/design-step.md`, which must happen before the first CAD call, Claude is to build each line's internal estimating model in a new Autodesk Fusion document. Each feature cites where it came from, and the document-integrity check is run before and after. A geometry estimate is emitted with `approval.status: draft`.

**Step 8, Gate 3.** The estimator confirms the design.

**Step 9, hours.** The work passes to the `quote-build` skill, whose SKILL.md and `reference/hours-ladder.md` are loaded first. The feature path always runs. The CAM path runs where Fusion Manufacturing and plant cutting data exist. Setup hours and run minutes are produced per operation as low, expected and high values, each labelled with its basis, and each toolpath is verified by geometry.

**Step 10, the ladder.** Still through `quote-build`, every operation is taken down a ranked list of sources: routing first, recorded actuals second, geometry-derived third and first principles last. Variance appears wherever two sources exist, setup stays separate from run, and capability flags and a load check by work center are added.

**Step 11, two documents and Gate 4.** `quote-build` emits a customer quote and an internal sheet, each between delimiters:

```
=== CUSTOMER QUOTE — SENDABLE ===
=== END ===

=== INTERNAL COST SHEET — NOT FOR CUSTOMER ===
=== END ===
```

The outbound check is run on the customer quote. At Gate 4 the estimator reviews the quote and releases it.